**I assumed workspace tags would be a list of labels and the dates would be Unix epoch numbers. Is that how the Claude API returns them?**

Neither assumption matches Anthropic's sample response for Get Workspace (`GET /v1/organizations/workspaces/{workspace_id}`). There, `tags` is a JSON object that maps string keys to string values, such as `"env": "prod"` and `"team": "platform"`. The `created_at` and `archived_at` fields are timestamp strings like `"2024-10-30T23:58:27.427722Z"`. If you also display the Workspace's color, `display_color` arrives as a hex color string such as `"#6C5BB9"`. The relevant excerpt:

```json
{
  "archived_at": "2024-11-01T23:59:27.427722Z",
  "created_at": "2024-10-30T23:58:27.427722Z",
  "display_color": "#6C5BB9",
  "tags": {
    "env": "prod",
    "team": "platform"
  }
}
```